Claude API credits from a Claude Max, Ultra, or Team plan last for a single billing cycle. They arrive shortly after the plan payment is processed, and whatever is unused when that cycle ends expires without rolling over. Annual plans work on a monthly rhythm instead: the credits arrive each month and any remainder expires each month, so they can't be stockpiled either way.